**A helpful shortcut that has to be undone**

To save time, a teammate at a veterinary-scheduling startup opened the Azure portal and gave Anthropic's app read permission on the subscription by clicking through the menus. The permission is plainly there, but the connection check keeps failing.

The check belongs to the Verification Portal, where an Azure subscription is linked to Anthropic, and it reports "Couldn't verify access". The Verification Portal supplies two commands for the Azure setup. When none of its listed causes fits and Anthropic's app received the Reader role in some other way, such as through the Azure portal, the repair has two steps:

1. Delete the Reader role assignment that was made the other way.
2. Have a subscription owner run the second of the Verification Portal's two commands again.

The deletion comes first, and the person who reruns the command needs to be an owner of the subscription.